Priya, a backend developer at a tutoring company, finds that her Express server rejects every meeting notification from Zoom with a `401`, although her secret is correct. She copied the webhook handler from the distributed meeting fallback architecture reference in the Zoom plugin (`partner-built/zoom-plugin` in `anthropics/knowledge-work-plugins`) but skipped one step.

The reference says that capturing the raw request body is required for Zoom webhook signature verification. Its `verifyWebhook` function computes an HMAC SHA-256 over `v0:${ts}:${rawBody}`, and the handler reads that body from `req.rawBody`. When nothing sets the property, the handler falls back to an empty string and the signature does not match.

The fix is a `verify` callback on the JSON parser, which saves the incoming buffer as UTF-8 text:

```ts
app.use(express.json({
  verify: (req: any, _res, buf) => {
    req.rawBody = buf.toString('utf8');
  },
}));
```